Three to five years of past financials are the starting material for a Discounted Cash Flow (DCF) model in `valuation-methodologies.md`, the valuation reference of Anthropic's initiating-coverage skill. From them the analyst computes historical free cash flow: EBIT multiplied by (1 - Tax Rate), plus depreciation and amortization, minus capital expenditures, minus the change in net working capital. Growth rates, margins, trends and cyclicality are examined as well. The reference names this first DCF step Historical Financial Analysis.